The top-level `status` in the result of `mcp_oauth_validate`, the call that diagnoses an `mcp_oauth` vault credential in Claude Managed Agents (beta), has three values. `valid` means the token works and no action is needed. `invalid` means the grant is gone or the OAuth server rejected the refresh with a 4xx, so prompt the end user to re-authorize. `unknown` signals a transient error (5xx, 429 or network failure), so wait and retry. C# and Go spell the field `Status`.